Mei runs engineering for an online cooking school. Instructors and students join the same video sessions, and she wants the join pass to reflect who someone is. For some sessions she would also like the pass to last a different length of time than usual.

In the partner-built Zoom plugin, the Video SDK Token Contract Test Spec covers both wishes with optional inputs to the backend token contract. `roleType` shapes the role or permissions in the token claims, the statements carried inside the token. `expirationSeconds` overrides the token's TTL (time to live, how long it stays valid), but only within the policy window, so Mei cannot use it to stretch a token past what policy allows. Neither field has to be sent. The request still needs the two required inputs, `sessionName` and `userName`.